**`claude mcp add --scope project`**

Passing `--scope project` to `claude mcp add` tells Claude Code to store a Model Context Protocol (MCP) server in the `.mcp.json` file at the project's root, the file teams share through version control. Claude Code creates the file or updates it automatically.

```bash
claude mcp add --transport http shared-server --scope project https://example.com/mcp
```

The resulting file has this format:

```json
{
  "mcpServers": {
    "shared-server": {
      "type": "http",
      "url": "https://example.com/mcp"
    }
  }
}
```